Mei, a freelance web developer, is packaging her Claude Code setup to reuse across client projects. She has created `my-plugin/` with its `.claude-plugin/plugin.json` manifest. Her project has agents and skills under `.claude/` but no commands folder, and she isn't sure where the files belong or whether the missing folder matters.

In a Claude Code plugin, these directories go at the plugin root, meaning directly inside `my-plugin/`. From the project root, the directory that contains `.claude/`, the copy commands are:

```bash
cp -r .claude/commands my-plugin/
cp -r .claude/agents my-plugin/
cp -r .claude/skills my-plugin/
```

The command for any directory that doesn't exist is skipped, so Mei leaves out the first line. She then runs `ls -a my-plugin` and confirms that `agents` and `skills` appear next to `.claude-plugin`.